**Q: What's this "EFS" thing from Anthropic, and can we use it yet?**

EFS stands for Enterprise Frontier Safeguards, which Anthropic announced in the Claude changelog on September 1, 2026. As of that date it was not yet running. The announcement said that eligible enterprises could now request access, and that EFS would start rolling out later that fall. So the September 1 entry opened the request process, while the rollout itself was scheduled to begin afterward, during fall 2026. The offer to request access applied to eligible customers only.